A DevOps contractor, Amara, has installed a client's own GitHub App and stored its ID and private key as secrets. She now needs Claude to act with that app's access when the workflow runs. With the Claude Code Action this takes two steps. The first, given `id: app-token`, runs `actions/create-github-app-token@v1` to generate a token from the app ID and private key. The second passes that token to the action as `github_token`, next to the Anthropic API key:

```yaml
- name: Generate GitHub App token
  id: app-token
  uses: actions/create-github-app-token@v1
  with:
    app-id: ${{ secrets.APP_ID }}
    private-key: ${{ secrets.APP_PRIVATE_KEY }}

- uses: anthropics/claude-code-action@v1
  with:
    anthropic_api_key: ${{ secrets.ANTHROPIC_API_KEY }}
    github_token: ${{ steps.app-token.outputs.token }}
```

The name `app-token` in the last line matches the `id` of the first step.